A latency figure that seems off, a score that seems undeserved and scaffolding that seems faulty are three different worries about an eval for a Claude API application, and an eval health audit files each under its own heading. Whether cost and latency are measured correctly falls under metrics hygiene. Whether the scoring is right belongs to grader design. Whether the scaffolding is right is the subject of harness design.